**Decision guide: scope and supply-chain role under the ai-inventory skill**

The `/ai-inventory` skill, part of the ai-governance-legal plugin in Anthropic's claude-for-legal repository, records how each AI system stands under the EU AI Act. The questions below follow the skill's tests, whose results a lawyer verifies against the current text of the Act. Ask them about one system at a time.

**Is there an EU nexus?** The skill uses this term for three situations: deployment in the EU/EEA, an offer to users in the EU/EEA, or use that produces outputs affecting people in the EU/EEA. A yes to any one of them means EU AI Act analysis applies.

**Do you bring the system into the EU from a provider established outside it?** That fits the importer test.

**Are you established in the EU and acting on behalf of a non-EU provider?** That fits authorized representative.

**Do you make the system available on the EU market without being its provider or importer?** That fits distributor.

**Do you build a general-purpose AI system, or some other AI system, into a product carrying your name or trademark?** That fits product manufacturer, and the skill treats you as the provider for that product.

**Did you start by using a vendor's system and then change it?** A company that uses a system under its own authority is a deployer, but the skill warns that substantial modification may make it a provider of the modified system. Its examples are fine-tuning on the company's own data, changing the intended purpose and rebranding. Claude is told to raise this dual-role flag for any change that goes beyond configuration, and the point is marked for verification against current AI Act text, Article 25, on provider obligations and substantial modification.